Before a long stint abroad, a freelance photographer wants to go over her vaccinations, allergies and current prescriptions. She asks which parts of her medical history Claude could reach if she connected her records.

The HealthEx plugin for Claude, which connects Claude to a user's health records, answers this in its marketplace listing. It provides nine tools:

```
get_health_records
get_medications
get_lab_results
get_vitals
get_allergies
get_immunizations
get_conditions
get_care_plan
search_health_data
```

Going by their names, three of them match her questions directly: `get_immunizations` for vaccinations, `get_allergies` for allergies and `get_medications` for prescriptions. The other HealthEx tools are named for lab results, vitals, conditions, a care plan and health records in general. Eight of the nine names begin with `get_`, and the remaining one, `search_health_data`, is named as a search tool.